**How do I connect a Claude Code self-hosted runner to our own Agent Proxy? I was going to embed the credentials in the URL.**

Leave the credentials out. The runner's `--agent-proxy-url <url>` flag takes the `https://` URL of a self-hosted Agent Proxy, and that URL must have no user name or password. The matching environment variable is `SELF_HOSTED_RUNNER_AGENT_PROXY_URL`, and the setting is unset by default.

One conflict to check in your existing launch configuration: `--agent-proxy-url` can't be combined with `--proxy-authorization-command` or `--proxy-authorization-file`. The runner is the process that executes cloud sessions on your hosts in a self-hosted environment, which is in public beta on Team and Enterprise plans.